Channel setup in Claude Tag covers the tools connected to a channel, the channel's instructions and its routines. It is done once, and all three then work for everyone in that channel. Every addition pays off on later work, making the next request to Claude shorter and the result better.